**Getting a 404 when blocking a connector that vanished from the directory**

*A connector that people requested no longer appears in our connector directory. Set Connector Request Block gives me `404`. The beta header is there. What now?*

That `404` is expected. In the Claude API's beta Connectors API (Claude Enterprise organizations only), the Set Connector Request Block endpoint, `POST /v1/organizations/connector_request_blocks/{directory_connector_id}`, can block only a connector that the connector directory lists and shows to your organization. Any other connector returns `404`.

For a connector that the directory no longer shows, take the other route: deny its Connector Request with `block`. That sets the block, which stops your members from asking for the connector.